`input_json_delta` events carry a tool's input on a Claude API stream. By default, the API buffers and validates each tool-input parameter before it emits any such event for that parameter. With a small input like `{"location": "Paris"}` the delay is invisible. A tool that takes a file body, a code block or a document is different, because nothing arrives until the whole parameter has been generated. A 20K-token parameter produces a silent gap of several minutes on the stream.